`CreateVault`, `ListVaults`, `GetVault`, `UpdateVault`, `ArchiveVault` and `DeleteVault` authorize the Claude Managed Agents vault routes on Claude Platform on AWS. Each is an AWS IAM action with the `aws-external-anthropic` prefix.

| Route | Action |
| --- | --- |
| `POST /v1/vaults` | `CreateVault` |
| `GET /v1/vaults` | `ListVaults` |
| `GET /v1/vaults/{id}` | `GetVault` |
| `POST /v1/vaults/{id}` | `UpdateVault` |
| `POST /v1/vaults/{id}/archive` | `ArchiveVault` |
| `DELETE /v1/vaults/{id}` | `DeleteVault` |

CloudTrail logs every vault route as a Management event, and that includes the routes under `/v1/vaults/{id}/credentials`.